**Study Notes: Two JPMorganChase Businesses and Their Results with Claude**

Anthropic's November 9, 2026 article on the JPMorganChase rollout described both the Commercial and Investment Bank and the Asset & Wealth Management business. It reported greater speed in each and attached a different detail to each.

**Commercial and Investment Bank**
- The reported result was that work moved into production faster.
- The resulting capacity was redeployed by the firm against its business priorities.

**Asset & Wealth Management**
- The structure was small, empowered teams that joined technology and product experts with the people who had the deepest business insight and the boldest ideas.
- Anthropic said this structure was making it easier to build and deliver customized client investment solutions at scale.
- Claude Code was by then part of the engineering workflow.
- Teams were moving faster, and every change went through more rigorous testing before reaching clients.

**Telling them apart.** The Commercial and Investment Bank account pairs speed with redeployed capacity. The Asset & Wealth Management account pairs speed with stricter testing, and it adds a description of how teams were formed.

**Rules at the level of the firm.** Anthropic described two access rules at JPMorganChase. Access widens in stages. A new Claude model must also pass through JPMorganChase's own approval process first, and nobody at the firm can use that model until it has.